CLAUDE.md is a markdown file of persistent instructions for Claude Code. Its content isn't part of the system prompt: Claude Code delivers it as a user message that comes after the system prompt. Claude reads the content and tries to follow it, but strict compliance isn't guaranteed. The lack of a guarantee matters most for instructions that are vague or that conflict with each other.